**What does that dated string under `tools:` give my agent?**

*New here. The sample agent file for self-hosted Claude Managed Agents has a single tool entry with numbers at the end. How can the agent use bash when bash isn't listed?*

The entry is a tool type, `agent_toolset_20260401`, and with it the quickstart's file equips the agent with the built-in tools:

```markdown
tools:
  - type: agent_toolset_20260401
```

That is why you can ask the quickstart agent to use the bash tool with nothing else listed. The same file, `quickstart-agent.md`, also lets the agent run those tools without asking you first, so don't expect an approval prompt. On the Docker Compose development stack, tools execute in containers on the Docker host, so use a machine with nothing you need to protect.